# Per-language reference: wrapping an MCP server as Managed Agents custom tools

In Claude Managed Agents (beta), an MCP server that only your network can reach is made available by declaring its tools as custom tools and serving them from a self-hosted sandbox worker. The Anthropic SDK's client-side MCP helpers turn the server's tools into runnable tools that the worker accepts. The helpers need an MCP SDK installed alongside the Anthropic SDK.

The table gives the install for each language. It also names the setting you configure and hand to the MCP transport when the server needs credentials.

| Language | MCP SDK install | Setting for credentials |
| --- | --- | --- |
| Python | `pip install "anthropic[mcp]" "mcp>=1.24"` | `http_client` |
| TypeScript | `npm install @modelcontextprotocol/sdk` | `requestInit` |
| Go | `go get github.com/modelcontextprotocol/go-sdk` | `HTTPClient` |
| C# | `dotnet add package ModelContextProtocol` | `AdditionalHeaders` |
| Java | `com.anthropic:anthropic-java-mcp` | `.customizeRequest()` |
| PHP | `composer require mcp/sdk` | `headers` |
| Ruby | `bundle add mcp faraday event_stream_parser` | `headers` |
| Rust | `cargo add rmcp --features client,transport-streamable-http-client-reqwest` | `.custom_headers()` |

Serving the tools through `EnvironmentWorker`, the SDK's worker, is limited to three of these languages. In each, you call one helper to convert the MCP tools and register its output together with the built-in agent toolset.

| Language | Converts MCP tools | Built-in toolset | Factory that takes both |
| --- | --- | --- | --- |
| Python | `async_mcp_tool()` | `beta_agent_toolset_20260401()` | `tools` |
| TypeScript | `mcpTools()` | `betaAgentToolset20260401()` | `tools` |
| Go | `mcp.NewBetaTools()` | `agenttoolset.BetaAgentToolset20260401()` | `ToolsFunc` |

A Go developer, for example, runs `go get github.com/modelcontextprotocol/go-sdk`, configures `HTTPClient` if the server requires authentication, converts the tools with `mcp.NewBetaTools()`, and returns them from `ToolsFunc` next to `agenttoolset.BetaAgentToolset20260401()`.